A procurement lead named Tomasz tracks software contracts in a spreadsheet. Last quarter he missed a cancellation window, and he still forwards every vendor agreement to whichever lawyer answers first, hoping it is the right one.

The Commercial Legal plugin for Claude Cowork covers this kind of work. It is one of twelve practice-area plugins for legal teams. It reviews vendor agreements, NDAs and SaaS subscriptions against a playbook, which can be sales-side or purchasing-side, so Tomasz's team would use its purchasing positions. The plugin also tracks renewals and cancel-by deadlines before they are missed, routes escalations to the right approver, and translates reviews into summaries that business stakeholders will read. Its skills include `/review`, `/stakeholder-summary` and `/cold-start-interview`. Where an admin manages plugins, it may not be available yet.